**A colleague mentioned "fan-out plus adversarial verification" for Claude Code workflows. What does that look like in practice?**

It is a pattern for dynamic workflows, the scripts Claude writes to coordinate many subagents through the Workflow tool. The Claude Cookbook fact-check of a draft investor update, launched from the Python Agent SDK, shows it in four stages:

1. **Extract:** one agent reads the draft and pulls out the factual claims.
2. **Verify:** one agent per claim runs in parallel, reading the source documents fresh in its own clean context. This is the fan-out.
3. **Adversarial check:** skeptic agents challenge the verdicts. In the example's prompt, each "confirmed" verdict gets one skeptic.
4. **Report:** one final agent compiles the verdicts into a go/no-go report, which is returned as the workflow result.